# Review comments on a team's Claude Code cheat sheet

A developer submitted this draft for the team wiki. It describes Claude Code, Anthropic's coding agent.

```
1. /init prints an overview of the project.
2. /pr [URL] only looks at the diff.
3. Put new team commands in .claude/commands/.
4. Skills have to be written by hand.
```

**Line 1: change requested.** The draft omits the file that the command creates. `/init` scans the project and writes `CLAUDE.md`, a summary of the architecture, the conventions and the build commands. Readers should expect to see that file.

**Line 2: change requested.** This understates what `/pr` gathers. With the GitHub CLI authenticated, Claude Code fetches the review comments and the CI status along with the diff. It then reads the changed files in their full repository context.

**Line 3: change requested.** `.claude/commands/` is the legacy path. It remains supported, so existing files there still work, but skills are the recommended form. A skill is a reusable multi-step prompt stored in a `SKILL.md` file. Please point readers to skills.

**Line 4: incorrect.** Claude Code writes the skill when asked in plain language, following the pattern `make me a /[name] skill that [steps]`. Please include this example:

```
> make me a /ship skill that runs the tests, runs the linter, looks at git diff, and drafts a conventional-commit message — then shows me the message without committing
```

That request produces a `SKILL.md` file in `.claude/skills/ship/`.

**Before publishing.** Because Claude Code ships frequently, check every version-specific detail on this sheet against code.claude.com/docs before it goes out to the team.